One vendor emails a cost analyst "$410 for 200" while a rival quotes per piece. She is tempted to divide and line the two up side by side.

The supplier-bid contract in Anthropic's claude-for-manufacturing plugin does not store that division. A bid quoted as a lot price is recorded with `unit_price: null`, and the supplier's wording stays verbatim in `as_quoted`, as in the contract's made-up example:

```yaml
breaks:
  - quantity: 200
    uom: each
    unit_price: null
    as_quoted: "$410 for 200"
```

Dividing a lot price by quantity is the buyer-side normalisation that the mandated response format, the format the request package asks suppliers to use, exists to avoid. The comparison from the `supplier-quote-request` skill may show the division labelled *derived from a lot price, not quoted*, but it never ranks on it. The unit price cell reads *not quoted per unit*, and the bid is not ranked at that quantity break.